Paying large-model rates to search for pages, read them and pull out facts buys little, since that work takes in a great many input tokens and rarely involves hard reasoning. Most research that a coordinator agent delegates in Claude Managed Agents (beta) looks like this. The remedy is a worker agent on a small model, for example Claude Haiku 5.5, that does the bulk reading. A coordinator on `claude-opus-5-6` then keeps its own tokens for planning the work, checking findings and synthesizing the result.